**Briefing: Deployment Speed at Athena Intelligence**

**Subject.** Athena Intelligence is a startup that offers an AI-native workspace and an autonomous agent built on Claude. All figures here come from Anthropic's case study on the company.

**Headline figure.** Athena takes enterprise workflows to production in 4–8 weeks. The comparison point is the industry standard of 6–12 months for a traditional enterprise AI deployment to go live. Once running, multi-step analyst workflows that took days are completed in hours.

**The four-week case.** Legal, HR and finance teams at a Fortune 500 company had spent millions on competing platforms that failed to deliver insights from fragmented legacy systems. In four weeks Athena delivered a custom workflow solution, KPI (key performance indicator) dashboards for multiple departments, and a CEO productivity agent. The platform it replaced had needed 12+ months of implementation. The CEO productivity agent produces a daily executive briefing by pulling simultaneously from email, calendar, CRM (customer relationship management) and financial reporting systems, and it was configured through natural language prompts rather than custom code.

**The eight-week case.** A leading global professional services firm went to production across multiple practice areas in eight weeks. A technology lead at that firm said, "Athena's not a tool anymore."

**After go-live.** New departments are onboarded in hours once the initial deployment is in place. Athena uses natural language configuration instead of custom model training: a workflow is defined in a system prompt, the set of written instructions that directs the model. Business users can create and adjust these workflows themselves, without developers.